**Meshy plugin in the Claude marketplace**

*I'm new to 3D work and spotted something called Meshy among the Claude plugins. Am I right that it only makes static 3D models, or can it do more than that?*

It does more than that. Meshy is a plugin in the Claude marketplace, listed at claude.com/marketplace/plugins/meshy with the "Anthropic verified" label, and it works through the Meshy AI API. According to its listing, it generates 3D models, and it generates textures and images as well. It can also rig characters, meaning give them a skeleton so they can be posed, and then animate them. The last capability in the listing is preparing models for 3D printing.